**What happens under the Anthropic Terraform CLA if someone sues over patents?**

Section 3 of the Anthropic Terraform project's Individual Contributor License Agreement (CLA) v2.2 ends that party's patent licenses. The clause applies when any entity institutes patent litigation against the contributor or any other entity, alleging that the contribution, or the Work it went into, constitutes direct or contributory patent infringement. "Work" refers to products owned or managed by Anthropic, PBC. A cross-claim or counterclaim in a lawsuit counts as such litigation. Any patent licenses granted to the suing entity under the agreement for that contribution or Work terminate as of the date the litigation is filed.